**UI calls of the Claude Code `diff` mod**

The Claude Code `diff` mod draws the `/diff` pane, which lists a session's uncommitted changes file by file with their hunks. On `$`, the object given to its hook functions `($, e, next)`, it calls these UI functions: `ui.open`, `ui.close`, `ui.focus`, `ui.invalidate`, `ui.log`, `ui.resolve` and `ui.status`. Outside the `ui` group, it also calls `command.register`.